**Broker flow: where the credential lives**

The broker flow is the in-app Entra ID sign-in option in Claude Desktop on 3P with Microsoft Foundry that relies on the operating system's identity broker, selected by setting `inferenceFoundryAuthFlow` to `broker`. After sign-in, the broker holds the credential. Claude Desktop stores only a reference to the signed-in account. The flow uses Web Account Manager on Windows or Company Portal on macOS and does not work on Linux.